The Valuecase App, which links Claude to a Valuecase workspace, offers template and property tools that include `get_template`, `get_template_space_properties` and `list_space_properties`. Its Claude marketplace listing mentions both templates and properties in its description, saying that users can spin up personalised spaces from templates and set custom properties. Spaces are Valuecase's digital sales rooms and onboarding spaces.